A `limited` network policy can permit outbound traffic beyond the domains named in its `allowed_hosts` list, and the Anthropic Terraform provider's `anthropic_beta_environments` data source shows two Booleans for this. Access to public package registries (PyPI, npm and others) is governed by `allow_package_managers`. Access to the MCP server endpoints that are configured on the agent is governed by `allow_mcp_servers`.